**Lazy authentication: when it fits**

Lazy authentication, which defers OAuth sign-in until Claude calls a tool that needs the user's account, is meant for MCP servers where some tools work without knowing who the user is. A store's connector for Claude is a typical case: its product catalog can be browsed anonymously, while its order history can't. To make Claude show the sign-in prompt, the server sends a challenge, and that challenge follows the MCP authorization specification.